**Our main marketplace is huge, and creating a plugin in it now returns 400. Is there a cap, and where else may I publish?**

There is a cap. In the Claude Enterprise Plugins API, `POST /v1/organizations/plugins` returns `400` when the target marketplace already holds 1,000 plugins. It also returns `400` when the marketplace is synchronized from Git. Upload to another `manual` marketplace, or, for the Git case, change the repository instead. The `marketplace_id` you pick must be an organization-owned `manual` marketplace. A member's personal marketplace returns `403`, and an ID that isn't one of your organization's marketplaces returns `404`. Take valid IDs from `GET /v1/organizations/plugin_marketplaces`. A `400` can also mean that the upload itself breaks the upload requirements.